A quality engineer spots a hole on a customer's drawing with no tolerance printed beside it and wants to know what Claude will put on the intake form. The customer-inquiry-intake skill in the Claude for Manufacturing plugin has Claude read the drawing callout by callout: every dimension and tolerance with its view and zone, the datums as the drawing identifies them, and every key characteristic by its label.

Each `specs` entry records how it was read in `reading_basis`, with one of four values: `printed_callout`, `general_note`, `from_text` or `unreadable_flagged`.

If the drawing states a general tolerance, applying it to the hole counts as reading, not inferring, and Claude must cite the note beside the feature. If the drawing offers no such note, Claude doesn't fill the gap with a usual value, because assigning a tolerance from what is typical is never done.